Validate Plugin Marketplace Archive, a Plugins API endpoint for Claude Enterprise organizations, has a rate limit of 10 requests per minute per organization. That allowance is shared with the other marketplace validation endpoint, Validate Plugin Marketplace Repository. In addition, each validation request counts toward the 300 requests per minute that Plugins API `GET` requests share, even though the archive validation is itself a `POST`.